A sales brief has to answer questions that product-level totals leave open. Which size, colour or option is really selling? Is there enough stock to justify a promotion? Later asset generation also needs pictures and product text to work from. Variant performance, inventory on hand, and product images and descriptions cover these three needs in that order. All three come from Shopify, alongside per-SKU sales, when Claude runs the content-strategy skill in Anthropic's Small Business plugin.